`attorney-assist` is a skill in the LegalZoom plugin, which appears in the Claude plugin marketplace. The skill connects the user directly to a LegalZoom attorney, and it does so with full conversation context, so what has been discussed goes along with the connection. One condition applies: using `attorney-assist` requires a LegalZoom Business Attorney Plan.